**ZoomVideoSDK.Wrapper: what the review credits**

ZoomVideoSDK.Wrapper is the C++/CLI wrapper that lets C# WinForms and WPF apps use the native Zoom Video SDK. The review in the Zoom plugin's "UI Integration Guide for Zoom Video SDK Windows" credits it on six points. It uses `gcroot<T^>` to prevent garbage collection, and it follows the finalizer-plus-destructor cleanup pattern. YUV conversion uses `LockBits`, which the guide calls 100x faster than `SetPixel`. Its `SimpleNativeHandler` implements all 80+ delegate callbacks, every operation produces a status message, and `StopVideoPreview` cleans up its handler.